**After a workflow finishes, when exactly does the agent get to respond?**

In Claude Managed Agents (beta), `workflow_run.status_ended` carries the workflow run's `result`, and the agent then gets a turn to read how the run ended. The timing depends on the session:

- At the session's budget, or while the primary thread waits on your client, the turn comes later.
- After an interrupt, it might not come; send a `user.message` or read `result` yourself.
- After an archive or a termination, it doesn't come at all.

Async tools change one of these cases: with them, the agent can read how a run ended while a call is still waiting on your client.